Season recaps for an amateur football league cover every match of every club, and they rarely fit in one reply. The site runs on Claude Platform on AWS, and its developer is choosing a model that can finish a recap in a follow-up call without starting over.

Resumable Messages do that: a long turn pauses with a resumption token, and a later request sends the complete blocks and the token to continue. The feature is in beta and requires `resumption-2026-10-08`.

Claude Platform on AWS supports it on the Messages API with eleven models. Three are Fable models (Claude Fable 5.2, 5.1 and 5), four are Opus (Claude Opus 5.6, 5.5, 5 and 4.8), three are Sonnet (Claude Sonnet 5.6, 5.5 and 5), and the last is Claude Haiku 5.5. No Claude Mythos model is among them.